**Keeping the frontier model away from raw web pages**

Suppose you want a frontier model's judgment on a research question without paying that model to read every page. One answer is to let inexpensive models fetch and read the web in parallel, each inside a separate context window, and return only condensed findings. The expensive model then handles just two steps: deciding what to research and writing the answer. A Claude Cookbook notebook from July 2, 2026 builds this arrangement on Claude Managed Agents, which is in beta, and calls it the orchestrator pattern.